Every 24 hours by default, SPIRE rotates the keys that sign its JWTs, on the same schedule as the CA (`ca_ttl`). If Anthropic holds a copy of those keys that you registered directly for Claude API Workload Identity Federation, you must refresh it at each rotation. Add the incoming key ahead of its first use by workloads. Delete old keys after their tokens expire, since Anthropic keeps trusting any key left in place, with no time limit. This duty applies to federation issuers registered with an inline JWKS instead of a discovery URL.